# Decision guide: OpenAI SDK compatibility layer or the native Claude API

A developer who already uses an official OpenAI SDK has two routes to Claude. One is the OpenAI SDK compatibility layer, which accepts OpenAI-style requests after a few code changes. The other is the native Claude API.

**Choose the compatibility layer when the goal is evaluation.** Running existing prompts against a Claude model and comparing results is its main purpose. The feature has stable status on the Claude API and is intended to stay fully functional without breaking changes. Stability does not make it the production path, though. For most use cases it is not regarded as long-term or production-ready, and Anthropic gives priority to the reliability and effectiveness of the native API.

**Choose the native Claude API in these cases:**

| Need | Why the native API fits |
|---|---|
| Prompt caching | The compatibility layer does not support it. |
| Tool call JSON that follows a schema | The layer ignores `strict` for function calling, so conformance isn't guaranteed. Structured outputs in the native API enforce a schema. |
| System instructions added partway through a chat | The layer moves all system and developer messages into the top-level `system` field. The native API offers mid-conversation system messages. |
| The full feature set | PDF processing, citations, thinking and prompt caching are all part of what the native API provides. |

For example, a team can compare Claude against its current model through the compatibility layer, then move to the native Claude API to build a service that depends on caching and schema-enforced tool calls.